A developer who wants summary text to flow live while Claude reasons can't get it from Claude Opus 5.6 or Claude Sonnet 5.6 by changing the request. No parameter in the Claude API turns that on. Both models finish the reasoning of a `thinking` block first, and only then send that block's summary, which is the condensed version of the reasoning returned under `display: "summarized"`. The timing applies block by block.